The label "quality not checked" stays with a Claude API latency change that no eval has tested, appearing on the diff, the report and any commit message. It applies when a project cannot build an eval yet. In that case `/claude-api latency-optimize` puts the options least likely to alter answers at the top and suggests the cheapest acceptable check, such as viewing old and new outputs side by side on sampled real inputs. Shipping the unchecked change is the developer's decision, and the diff is made on request.